Partial results with a clear list of gaps can be more useful than a job that collapses on one error. In Claude Managed Agents (beta), you request that in words: tell the agent "One agent failing must not fail the run," have unread contracts listed as not covered, and ask for that list at the end. Duration is requested the same way, with a sentence like "Give the run a one-hour time limit." Both are prompt guidance for the background, multi-agent job called a workflow run, which Amazon Bedrock doesn't support.